Maksim Gorev, AI Engineer at Triple Whale, explained in Anthropic's case study why the company chose Claude 3.7 Sonnet as its default agent model. He said its agent workflows analyze up to 150,000 tokens worth of dashboards and metrics, and added: "Most AI models lose context when processing large volumes of numerical data, but Claude consistently maintains accuracy and provides trustworthy insights. During our evaluations, Claude produced the most reliable results without distorting figures."